**Failed clones in project threads**

Ask a Claude Code project thread to start from a nonexistent branch, and its clone fails. The same happens when GitHub rejects the clone, or when the repository can't be found under the name stored in the project. In all three cases the thread, which is the session Claude started for that task, reports "Unable to access your repository". The behavior is part of Projects, currently a public beta on Pro, Max, Ultra, Team, and Enterprise plans.